`HookInput` is the union of all hook input types in the Python Agent SDK (`claude-agent-sdk`), with one member per hook event. It is a discriminated union: the `hook_event_name` field determines which member a hook callback actually received, for example `PreToolUseHookInput` for `"PreToolUse"`.

```python
HookInput = (
    PreToolUseHookInput
    | PostToolUseHookInput
    | PostToolUseFailureHookInput
    | UserPromptSubmitHookInput
    | StopHookInput
    | SubagentStopHookInput
    | PreCompactHookInput
    | NotificationHookInput
    | SubagentStartHookInput
    | PermissionRequestHookInput
)
```